Legacy ZDR is Zero Data Retention without automated safety monitoring, the systems that look for misuse patterns across many requests. Real-time safeguards are still part of it. Anthropic doesn't store prompts or responses after the API response is returned, with an exception where storage is needed to comply with law or combat misuse. Enterprise Frontier Safeguards (EFS, in beta) is also ZDR but does include automated safety monitoring.